**How to check a subagent-as-tool change: the `diagnostics` case**

The support-desk example in Anthropic's single-agent-loop-kit repository includes a run from 2026-10-09, on `claude-opus-5`, that turned the `diagnostics` subagent into a tool called by the router. Its plan shows three kinds of check.

**1. Test the tool's contract with no model.** The run used 5 tests in `tests/test_diagnose_device.py`, which established the following:

| Input or result | Outcome |
| --- | --- |
| Call with no serial number | Refused before any model call |
| Result that is prose, misses a field, has a bad confidence value or has an extra field | Returned marked low confidence, with a caveat |
| Empty result | Error |

**2. Rerun selected tasks under new variant names.** A variant is a named set of eval results. When the person asked at the first check-in for t01 and t10 to be rerun, each task ran 4 times and the harness reported 0 errors. The old code ran from `main` as `baseline-t01-t10` and the new code from `as-tool-diagnostics` as `v1-t01-t10`. Using new names kept the original `baseline` and `v1` results as they were.

**3. Let the main agent verify the conclusion, or record why it cannot.** Step 4 of the kit's process says the main agent should check the tool's conclusion against data that is cheap for it to read. This run skipped that check. The router holds no data tools and can compare the conclusion only with the `evidence` list inside the result. Adding `lookup_error_code` to the router would have made a second change in a run limited to one.